**Anything to verify before changing our model string to `claude-opus-5-6` on Claude Models on Google Cloud (Anthropic managed)?**

One check applies if your organization has a zero data retention (ZDR) arrangement: confirm that the arrangement applies to Claude Opus 5.6 before you call the model. Do this ahead of the first request, including a trial run of sample code that names `claude-opus-5-6`, rather than assuming the arrangement extends to it.

The ID itself needs no adjustment. Claude Models on Google Cloud (Anthropic managed) uses the Claude API's model IDs, so `claude-opus-5-6` is the value for Claude Opus 5.6. If your Anthropic organization doesn't have access to a model you request, the response is a 404 `not_found_error`.